**Q: I export the spend CSV by hand every month. Can I pull a month of Claude spend per cost code programmatically?**

Yes, through the usage and cost reports. Turn on the Analytics API, have your Primary Owner create a key with the `read:analytics` scope, and group by your project tag:

```
GET /v1/organizations/analytics/cost?starting_at=...&ending_at=...&time_bucket_width=1d&group_by[]=tags.claude_project[cost_code]&limit=1000
Header: anthropic-beta: analytics-usage-cost-2026-08-24
```

Daily buckets (`time_bucket_width=1d`) cover up to 31 days per call, enough for a full month; keep paging while `has_more` is true. Tag filter text travels in the URL, so it may appear in request logs. Project tags are in beta on Claude Enterprise plans, and this API is in beta too, so paths and names may change.